A conversation can keep taking turns while a summary of its earlier part is being written, and those newer turns need not lose their thinking. Once the summary comes back, remove precisely the messages that were summarized, leave everything added afterward untouched, and start the history with the summary. It normally goes in a separate `assistant` message, though opening the first kept message with it is accepted too. In the Claude API this summary is the `compaction` block of on-demand compaction (beta `compact-2026-09-04`), and the first request arranged this way is said to adopt the block.